Eedi is a plugin listed in the Claude marketplace on claude.com. Its listing carries an "Add to Claude" link and sums up the plugin in one line: "Access Eedi's high quality math questions". The description of the questions as high quality is the listing's own wording. Once added to Claude, the plugin serves as a way to reach Eedi's math questions, which the listing refers to as Diagnostic Questions.